Two conditions must both hold before a platform offering Enterprise Frontier Safeguards (EFS) on Claude Platform deletes an external key and re-adds its customer's key. First, the key's user profile ID is absent or holds the wrong value. Second, the key isn't in use by any workspace. The ID is read from `user_profile_id`, which the Java SDK spells `userProfileId`, the PHP SDK `userProfileID`, and the C# and Go SDKs `UserProfileID`. This remedy addresses an error that can occur on attaching a customer's key: `key_profile_mismatch`.